**Working out which credential rules apply to a Terraform token**

On the Claude API, the resources that the Anthropic Terraform provider can manage depend on credential type: federation profile, login, workspace-scoped Developer API key or Admin API key. To place a token among these types, look at its origin. If the federation environment variables produced it, treat it as a federation profile, so Claude Managed Agents resources need a rule with `workspace:developer`. If you supplied it in the provider block's `auth_token` or in `ANTHROPIC_AUTH_TOKEN`, it's treated as whichever credential it originally came from.